Two Tier-1 SDKs is the lowest number that satisfies one goal in Model Context Protocol (MCP) work on tasks and events. SDK components that show how a server initiates notifications and how a client handles callbacks are called reference implementations. Having them in at least two Tier-1 SDKs is listed as a success criterion in the charter of the MCP Tasks and Events Working Group.